The moment containment first puts parts at or past a customer is saved by `ncr-writeup` in `ncr.md` as `escape_detected_at`. Later, when the flag naming a supplier as the cause is raised, `root-cause-capa` adds `determination_made_at` to `supplier-caused-flag.md`. Finally, `supplier-quote-request` notes the departure of the quote package as `rfq_issued_at` on its own sourcing record. These three stamps belong to the `supplier-escape-to-alternate-source` chain in Anthropic's Claude for Manufacturing plugin.